**Handling and restoring the Claude Desktop on 3P backup**

The backup of user data folders for Claude Desktop on third-party (3P), taken on Windows before a package change, contains full conversations and sign-ins. An administrator therefore encrypts it, restricts who can access it, and deletes it once it is no longer needed. When data has to be restored from the backup, the administrator contacts their Anthropic representative.